**Where did the calendar on the Routines page go? I'm in Code in Claude Desktop and only see cards.**

It was taken out, so there is nothing to switch back on. Claude Desktop v2.110.0, dated 2026-09-15, removed the calendar view from the Routines page in Code. With that release, routines always show as cards, which is the layout you are looking at. If a colleague's screenshot or an older walkthrough shows routines laid out on a calendar, it reflects a version of Claude Desktop from before v2.110.0.